**`codeSessionRetentionDays` in Claude Desktop on 3P**

`codeSessionRetentionDays` is a managed-configuration key for Claude Desktop on 3P, labeled "Code retention period" in the app. It takes an integer from 1 to 3,650 and has been available since version 1.52386.0. The app deletes Code sessions and conversations once they have been idle for that many days. The key works only in third-party mode. Leaving it unset means the app deletes no Code sessions, and a value the app cannot read also deletes nothing. Uncommitted work in a folder the user chose is kept.